**Messages held or refused after a settings typo in Claude Code**

A warning from Claude Code, together with cross-session messages that are unexpectedly held or discarded, can trace back to an invalid value. Where the bad value sits determines the result. Managed settings produce refusal, which lasts until an administrator corrects the entry. User, project, local, and `--settings` files produce a hold for that file, which ends once you correct or delete the value, though a `refuse` resulting from your other settings still applies. Look for a `crossSessionInbound` value other than `accept`, `hold`, or `refuse`.